**Avoiding spreadsheet answers based on partial context**

An explanation of a workbook can go wrong when it rests on only some of the tabs, because formulas on one sheet depend on cells in another. Reading every sheet first, and only afterward describing the connections, prevents that kind of mistake. Claude for Excel, the sidebar that brings Claude into spreadsheets on any paid plan, follows this sequence: faced with a question about the workbook, it goes through all the sheets instead of guessing.